# Briefing for the security operations team that monitors an EFS bucket

**Scope.** An AWS account holds an Amazon S3 bucket for Enterprise Frontier Safeguards (EFS), built by Anthropic's CloudFormation template. This briefing separates expected activity from activity worth investigating.

**Roles that look idle are normal.** Each stack contains seven IAM roles whether or not all are in use, so that a later decision about what the bucket keeps needs no stack update. Between them, they write, read, maintain, purge and verify retained data; write and delete transcripts; write and delete review cases, summaries and notices; and read cases and the customer's responses. None of them can write, change or delete a response.

**Some refusals are deliberate.** "Test setup" in the Claude Console, and the checks that follow later, read the bucket's configuration and try the roles, and certain tries are designed to be refused. They also write, read and delete one small object under `verify/` or `safeguards-data/verify/`. The transcripts check writes and deletes an object under `transcripts/test-setup/`.

**Role names affect access.** The bucket policy denies any IAM role whose name starts with `anthropic-efs-`. The exception is a role in the same AWS account, with no path, whose name starts with `anthropic-efs-<RoleDigest value>-`, where `RoleDigest` is the 20-character value that makes the stack's role names its own. An internal role that needs the bucket, the deploying role included, must have `anthropic-efs-` in neither its name nor its path.

**Broad privileges are the real exposure.** A person in the account who can create IAM roles, or who has wide S3 and KMS rights, can read transcripts, review files and file metadata, delete files and cut off Anthropic's access.

**Logging deletes.** With CloudTrail data events turned on for the bucket, each delete by a role is recorded with the role and its source identity. Lifecycle expiry produces no such event.